**Pinning a model to one AWS account**

Failover in the Claude apps gateway could let a model meant for one AWS account be served from another. To rule that out for a Bedrock upstream that uses `assume_role` (Claude Code v2.1.281 or later), such as `bedrock-isolated`, make it the sole key in the model's `upstream_model` map:

```yaml
    upstream_model:
      bedrock-isolated: us.anthropic.claude-opus-4-8
```

All other upstreams are then passed over, for the request itself and for the token count of an aborted request. This holds when the `models` entry uses a custom id instead of a built-in model name, for example `id: restricted-claude-opus-4-8`.